The trade-study-report skill in the Claude for Manufacturing plugin tells Claude to say explicitly when two options' weighted totals sit closer together than the scores' precision justifies, rather than present a false winner. Its example wording reads: "Options B and C separate by 0.1 on a scale where the individual scores are only confident to about 0.3. That is not a distinguishable result. The recommendation below is based on [stated reason beyond the score], not on B's marginally higher total."